Tide predictions for a surf school's Go booking assistant come from a vendor that hosts its own MCP server on the internet. Shift rosters come from a different MCP server, an executable sitting on the school's machine. The developer wonders whether one approach serves both.

Claude Platform has two routes, and the server's location points to the right one. For a remote MCP server that the Claude API can reach, such as the vendor's, look at the MCP Connector.

The local roster server suits the Anthropic Go SDK's `mcp` package (`github.com/anthropics/anthropic-sdk-go/v2/mcp`). With it, the application opens the MCP session itself, for instance by launching the executable through `mcpsdk.CommandTransport` from `github.com/modelcontextprotocol/go-sdk/mcp`. It then wraps each tool with `mcp.NewBetaTool(mcpTool, session)`, passes the results to the beta tool runner and keeps the session open until the runner finishes.